**Q: How does the sample skill in Anthropic's self-service analytics post wrap up? I remember it being split into parts.**

The skill template in the appendix of "How Anthropic enables self-service data analytics with Claude", published June 3, 2026, closes with "PART 3: DATA REFERENCES & RESOURCES". It follows PART 1 (MUST KNOW) and PART 2 (HOW TO DO). PART 3 contains two sections. Knowledge Base Navigation maps each business domain to its reference file. The Troubleshooting Guide covers cases where information is missing and lists gotchas in field naming. In outline, the headings look like this:

```
# PART 3: DATA REFERENCES & RESOURCES
## 📚 Knowledge Base Navigation
## ⚠️ Troubleshooting Guide
```